**The `cma-dispatcher` and `cma-sandbox` images**

`cma-dispatcher` and `cma-sandbox` are the two multi-platform images that each `sandboxes-vX.Y.Z` release publishes for self-hosted Claude Managed Agents sandboxes. Both are built for `linux/amd64` and `linux/arm64` and tagged with the release's version.

```
us-docker.pkg.dev/anthropic-public-registry/sandboxes/cma-dispatcher
us-docker.pkg.dev/anthropic-public-registry/sandboxes/cma-sandbox
```

The first holds the dispatcher binary on a distroless base with a CA bundle and nothing else. The second is Alpine with `bash`, `curl`, `jq`, the scripts `fetch.sh` and `worker.sh`, and the `ant` binary that `image/Dockerfile` pins and the release notes name.